A studio that builds mobile games has several teams in one Anthropic organization, and its operations lead, Tomasz, keeps confusing their areas when he opens the Anthropic Console. He would like each one to have its own color and a few labels saying who owns it.

Two optional arguments of the `anthropic_workspace` resource in the Anthropic Terraform provider handle this. `display_color` takes a hex color code that represents the Workspace in the Anthropic Console. `tags` takes a map of user-defined string key-value pairs. The provider's reference gives this example with sample values:

```terraform
resource "anthropic_workspace" "example_workspace" {
  name          = "Workspace Name"
  display_color = "#6C5BB9"
  tags = {
    env  = "prod"
    team = "platform"
  }
}
```

Tomasz can choose his own tag names with one restriction: keys may not begin with `anthropic`.